**`client.beta.agents.create` for a dynamic workflows agent (Python)**

`client.beta.agents.create` defines an agent in Claude Managed Agents (beta), and its `multiagent` argument can enable dynamic workflows, which let the agent run many agents in the background. In this Python SDK call the system prompt says when a run is wanted, and web search and web fetch are off because contract review doesn't use the web.

```python
agent = client.beta.agents.create(
    name="Contract Reviewer",
    model="claude-opus-5-6",
    system="You review contracts. When you're asked to review more than a few contracts, start a workflow run that reads them in parallel and combines the findings. Review one or two contracts yourself, without a run.",
    tools=[
        {
            "type": "agent_toolset_20260401",
            "configs": [
                {"name": "web_search", "enabled": False},
                {"name": "web_fetch", "enabled": False},
            ],
        },
    ],
    multiagent={"type": "multiagent_20261001", "workflows": {"type": "enabled"}},
)
```

The `multiagent_20261001` type can't be used on Amazon Bedrock.